**Q: In my experience, if the API stream stalls, Claude Code hangs forever and you have to kill it. Still true?**

That was the behavior that Claude Code 2.1.105 (April 13, 2026) set out to fix. The release improved the handling of stalled API streams: a stream that received no data for 5 minutes was aborted, and the request was retried non-streaming instead of hanging indefinitely.

The 5 minutes refers to time with no data arriving, so the retry isn't immediate when a stall begins. The same release also improved network error messages, so connection errors showed a retry message immediately instead of a silent spinner.